Claude Tag, which brings Claude into channels of a team workspace like Slack, can answer questions quickly, compile information from multiple sources, flag issues and draft entire documents. It can also make updates and changes directly in the team's tools. Claude Tag works from its own accounts, and it logs every change together with who asked for it. Availability covers Team and Enterprise accounts.